**`403`, `404`, `scan_pending` and `scan_failed` on a served-version change**

`POST /v1/organizations/plugins/{plugin_id}` in the Claude Enterprise Plugins API selects the version of a plugin that members are served, and it refuses some targets. A member-owned plugin returns `403`. A `served_version_id` that is not a version of this plugin returns `404`, and the correct ID comes from the plugin's version list. When content scanning is on, the version must be one that members can be served. Otherwise the response is `409 scan_pending` or `400 scan_failed`.